**Q: We dual-license under MIT and Apache 2.0. My understanding is that a Claude Code plugin manifest takes that as one string with OR in it. Correct?**

Correct. In `plugin.json`, the `license` field is a string, and the manifest reference in Anthropic's plugin-dev plugin shows multiple licenses written as one parenthesized expression:

```json
{
  "license": "(MIT OR Apache-2.0)"
}
```

The field's format is an SPDX identifier, a short code for a software license such as `"MIT"`. The Apache license is therefore written `Apache-2.0`, with a hyphen. For a single license, the value is just the identifier. The full list of identifiers is at https://spdx.org/licenses/.